An airport-shuttle dispatcher gets a message on her phone: "Is number 23 a complaint or a booking change?" A developer needs the label for the tests of a Claude-powered message sorter, but the dispatcher would have to open the file and scroll to answer.

In the `/claude-api build-eval` workflow, a request to label or classify a specific eval case (one example input that the app is graded on) quotes the relevant lines of that case directly in the question. A bare reference such as "case 17" sends the reviewer hunting for it.

The developer's revised question carries the text:

> A rider wrote: "Driver was 20 minutes late again. Move my Friday pickup to 5:40." Should this be labeled complaint or booking change?

The dispatcher now has everything that the decision needs in a single message.